**Frozen tool text: the rule without `inline-tools-2026-09-15`**

Frozen tool text means that each tool's definition remains unchanged for the life of a Claude API conversation. It is the rule for applications that do not send the `inline-tools-2026-09-15` beta header, because without that beta no content block can change a tool under the same name. Revised text is introduced when a new conversation starts. Editing the entry in `tools[]` is no workaround, since it restarts the prompt cache and invalidates earlier thinking blocks.